Priya administers a Claude Enterprise organization for a law firm's operations team. A new release of the team's contract-summary Plugin produces worse summaries than last week's release, and she wants members back on the old one.

The Update Plugin endpoint of the Plugins API, `POST /v1/organizations/plugins/{plugin_id}`, fits this need. It changes which stored version of an organization-owned Plugin is served to members, and rolling back to an earlier version is a typical use. Priya sends the ID of last week's version as `served_version_id`.

She should weigh one consequence before calling it. The request pins the served version, and pinning cannot currently be undone, neither through the API nor in claude.ai. The Plugins API is available to Claude Enterprise organizations only, and not to those with HIPAA readiness enabled.